**Troubleshooting: requests to Claude keep growing toward the context window limit**

**Symptom.** An application or agent built on Claude sends larger requests over time and is getting close to the limit of the context window, the space, counted in tokens, that holds what Claude receives.

**Cause 1: more files and search results.** Everything of this kind that you send lands in the context window. A single long PDF uses many tokens, so an app that keeps adding files uses up the available room.

**Cause 2: longer conversations.** A conversation gains tokens with each turn. An agent whose conversations keep getting longer moves toward the limit even when it sends no new documents.

**How to tell them apart.** Look at what has been increasing. If the number or length of attached documents and search results has risen, the first cause applies. If the number of turns per conversation has risen, the second applies. Both can be present at once, as in an agent that starts from a long PDF and then works through many turns.

**Where to learn the fix.** Claude Academy has a course on giving Claude the right context, and it is aimed at developers in this position, whose requests are nearing the context window limit. An app with a growing pile of files and an agent with lengthening conversations are its two example audiences. For the second cause in particular, the course teaches how to sustain an agent across many turns without exhausting the room in the context window.